Preview builds of an airline crew-scheduling assistant each need a throwaway workspace, and the build job should tidy up afterward. The developer wants that job to handle the workspace lifecycle and never be able to send a prompt to a model.

Claude Platform on AWS controls access through AWS IAM, where workspace management and model calls are different actions in the `aws-external-anthropic` namespace. A single Allow statement on the CI/CD role lists five workspace actions and no inference action:

```json
{
  "Version": "2012-10-17",
  "Statement": [
    {
      "Effect": "Allow",
      "Action": [
        "aws-external-anthropic:CreateWorkspace",
        "aws-external-anthropic:GetWorkspace",
        "aws-external-anthropic:ListWorkspaces",
        "aws-external-anthropic:UpdateWorkspace",
        "aws-external-anthropic:ArchiveWorkspace"
      ],
      "Resource": "*"
    }
  ]
}
```

`Resource` has to be `"*"` here, since creating and listing workspaces are account-scoped and a workspace ARN on those two actions does nothing.